# Troubleshooting: a Claude stream goes quiet during web search

**Symptom.** A streamed request to the Claude Messages API produces some text, sends a search query, and then delivers nothing for a while before continuing.

**Setup in which this happens.** The request has a `web_search` tool in its `tools`, which is how the Messages API turns on web search, the tool that gives Claude real-time web content with citations. Options such as `max_uses`, domain lists and `user_location` are set on that same tool.

**Cause.** The gap is expected. With streaming on, search events travel in the same stream as the text, and the stream pauses while the search runs.

**How to confirm.** Look at the events on either side of the gap. Before it, a `server_tool_use` block named `web_search` opens and its query arrives as an `input_json_delta`. After it, a new block carries the results:

```sse
event: content_block_start
data: {"type": "content_block_start", "index": 1, "content_block": {"type": "server_tool_use", "id": "srvtoolu_xyz789", "name": "web_search"}}

event: content_block_delta
data: {"type": "content_block_delta", "index": 1, "delta": {"type": "input_json_delta", "partial_json": "{\"query\":\"latest quantum computing breakthroughs 2025\"}"}}

// Pause while search runs

event: content_block_start
data: {"type": "content_block_start", "index": 2, "content_block": {"type": "web_search_tool_result", "tool_use_id": "srvtoolu_xyz789", "content": [{"type": "web_search_result", "title": "Quantum Computing Breakthroughs in 2025", "url": "https://example.com"}]}}
```

If the silence began right after the query in `partial_json`, the search itself accounts for it. The `tool_use_id` on the `web_search_tool_result` block, `srvtoolu_xyz789` here, equals the `id` of the `server_tool_use` block, which ties the results to the query that produced them.

**What to do.** Keep reading the stream through the pause. The results come next, and the answer with its citations follows them.